**Adding, finding and removing calendar resources in Zoom Rooms**

Attaching a calendar resource to a calendar service in Zoom Rooms maps to a `write` scope at the `admin` level:

```text
zoom_rooms:write:calendar_resource:admin
```

Looking up a resource by its ID uses `zoom_rooms:read:calendar_resource:admin`, removing one uses `zoom_rooms:delete:calendar_resource:admin`, and listing the resources of a calendar service uses `zoom_rooms:read:list_calendar_resources:admin`. None of these four granular OAuth scopes is shown with a `:master` variant. They appear in the Zoom Rooms Calendar table of `granular-scopes.md`, a reference file in the Zoom plugin's OAuth skill in Anthropic's knowledge-work-plugins repository.